`parentSettingsBehavior` is a key to set to `"merge"` when you deploy proxy variables for Claude Desktop local sessions to a computer that has no Claude Code managed settings yet. With that value, the policy that Desktop passes to sessions continues to apply. Windows brings a second side effect: creating a managed settings file takes WSL sessions away from developers until the administrator allows them.